Claude Duet, the proactive agent that Anthropic offers as a research preview, is a standalone app for iOS and Android. On a computer, it can be opened on the web at claude.ai. Users message Claude Duet in the app by text or voice to hand off work, and it uses their Claude account.